**Cleared turn-scoped system messages must be resent verbatim**

In the Claude Messages API, a system message with `clear_at: "next_user_message"` (beta header `mid-conversation-system-clear-at-2026-08-21`) is called cleared once a later user message exists. It stops rendering, but it remains part of the conversation history, and every later request must include it unchanged. Don't drop it, don't change when it clears, and don't regenerate its text from current state such as a new token count or timestamp. On models with preserved thinking, any of these edits makes every later thinking block fail the prefix check, and the request can return a 400 error.